**I'm writing the MCP config for the TRES Finance ERP rule skill and was planning read-only access. Which permissions does the tres-finance server really need?**

Read-only access isn't enough for the tres-erp-rule-suggestions skill, which asks for mutation and write permissions as well. The MCP config should include the tres-finance server with permission for `get_viewer`, which identifies the connected organization, and for `graphql_query` and `graphql_mutation`, which execute GraphQL queries and mutations against the Tres Finance API. It also needs read/write access to six entities: `internalAccount`, `integrationAccount`, `erp`, `subTransaction`, `transaction` and `report`. The skill uses these through the server to fetch data such as wallets and the chart of accounts, to validate, and to apply rules.